Going from an idea to a running hosted agent on Claude Platform takes four moves. The user says what the agent should do and what kicks it off (a person, an event, a schedule), that description is turned into an agent config, a sandbox is defined in an environment config, and a live test session runs the result. This describe, agent, environment, session sequence is the Claude Managed Agents onboarding flow, and its arc is shared with the Console quickstart.